**What is the Lumin thing I keep seeing in the Claude marketplace?**

Lumin is an extension listed in the plugins section of the Claude marketplace, where it carries the tagline "Smarter Workflows for Files and Signatures." Its listing names developers as the audience and says the extension helps them build smarter, more automated document workflows. The work it covers centers on documents: uploading files, converting Markdown to PDF, and handling signature requests, along with access to user profiles and workspaces. The marketplace page for Lumin includes an "Add to Claude" link.